A backend engineer fixed a broken step in one of the existing Claude Cookbooks, and while she was there she also refactored some code and updated a dependency. She is unsure which single label describes the work.

She does not have to choose one. The Type of Change section of the pull request template in the GitHub repository anthropics/claude-cookbooks tells contributors to check all that apply by replacing `[ ]` with `[x]`. It lists six options, and hers would look like this:

```markdown
- [ ] New cookbook
- [x] Bug fix (fixes an issue in existing cookbook)
- [ ] Documentation update
- [x] Code quality improvement (refactoring, optimization)
- [x] Dependency update
- [ ] Other (please describe):
```

A bug fix here means fixing an issue in an existing cookbook, and code quality improvement covers refactoring and optimization. A contributor who ticks "Other" is asked to describe the change.